An accounting platform runs a month-end agent that hands work to other agents. Sessions that are already open carry on, but each attempt to start a new one returns a 400 error. The main agent's tool list looks clean.

The likely culprit in Claude Managed Agents (beta) is a custom tool, meaning a user-defined operation run by your application, whose name starts with `ant__`. A new session is refused with a 400 error when such a tool is found in any of three places:

- on the session's agent, after any overrides
- on an agent in the `predefined_agents` list of `subagents`
- on an agent in the `predefined_agents` list of `workflows`

The list is spelled `predefinedAgents` in Java and PHP, and `PredefinedAgents` in C# and Go. Existing sessions aren't affected, which matches the symptom. The team should inspect those listed agents and rename or remove the offending tool.